**Why a bash line in a plugin command fails**

A shell line like the one below, placed in a Claude Code plugin command, will fail if the command has no Bash permission, according to Anthropic's command-development skill in the plugin-dev plugin.

```markdown
!`bash script.sh`
```

Granting the permission happens in the frontmatter, the YAML block between `---` markers at the top of the command file, with an entry such as `allowed-tools: Bash(*)`. The skill's examples name the omission "Forgetting to allow required tools" and count it among four common mistakes.